While building a searchable library of good Claude Code sessions for new hires, a developer at an online retailer opens an exported conversation and sees a database password that a colleague had pasted into a prompt. He had assumed secrets would be starred out.

The Compliance API doesn't do that. For Claude Enterprise organizations, the endpoint `/v1/compliance/apps/sessions/local/{session_id}/messages` rebuilds the transcript of a local session (one run on a user's machine) from the captured Claude API calls. It returns user prompts, assistant text, tool calls, and the text portions of tool results exactly as they were sent, apart from size truncation. URLs, credentials, and personal data are left unmasked.

A password typed by a user, or printed in a tool's text output, can therefore appear verbatim. Transcripts must be treated as sensitive, so the developer should review them before anything reaches the shared library.